A chief of staff at a design agency has a finished draft of a monthly status report, but it reads a little stiffly, and she needs it as a short post in the team channel and not as a document. The last step of the stakeholder-update skill in Anthropic's Product Management plugin, called Review and Deliver, handles this stage. After generating an update, the skill tells Claude to ask whether the user wants to adjust tone, detail level or emphasis. It also tells Claude to offer formatting for the delivery channel, naming email, chat post, doc and slides. If a chat tool is connected (the skill's `~~chat` placeholder), Claude is also to offer to draft the message for sending. She can ask for a warmer tone and choose the chat post format.